**Two gripes with the new look of Claude Code in VS Code: I keep clicking to expand commands and thinking, and a popup appears whenever I select text. Any settings for these?**

Each gripe has its own setting, both added for the new look in VS Code by Claude Code 2.1.361 (January 6, 2027).

- `claudeCode.expandByDefault` starts commands and thinking expanded, which saves you from opening them one at a time.
- `claudeCode.showSelectionActions` lets you turn off the popup that you see on selected text, the one offering Quote and Side question.

The first controls how commands and thinking first appear, and the second controls the selection popup, so change whichever matches the behavior that bothers you, or change both.